The up and down arrow keys (↑ / ↓) scroll through your prompt history in Claude Code. Prompt history means the prompts you entered previously, and the arrows let you browse them from the keyboard. A separate shortcut, Ctrl + R, searches the history in reverse. Shortcuts are not identical everywhere: they vary slightly by terminal and IDE, and pressing `?` within a session gives the precise list for the one you are using.